The Individual Contributor License Agreement v2.2 for Anthropic's k12-teacher-skills project contains a warranty disclaimer in Section 6, Support and Warranties. Unless required by applicable law or agreed to in writing, contributors provide their Contributions (the original works they intentionally submit to Anthropic, PBC) on an "AS IS" basis. They give no warranties or conditions of any kind, either express or implied. The disclaimer names, without limitation, warranties or conditions of title, non-infringement, merchantability, and fitness for a particular purpose.